An IT lead is replacing two hundred laptops and keeps hearing that staff can't carry their Claude Desktop chats over. A peer at another kind of deployment told her to set some configuration keys.

In Claude for Government, the control is a switch in the admin portal. A tenant administrator or organization owner goes to **Settings > Config > Product availability** and turns on **Export and import between computers**. This switch is used in place of the `claudeAiImport` keys that other deployments set.

With the move allowed, members see an **Export…** button under **Settings > Import & export** and can export a zip file, given Claude Desktop 6.6395.0 or later on both computers, the same operating system, and the same tenant (the agency's deployment). Skills, scheduled tasks, plugins, and local MCP servers each need their own switch on as well.